**Why Claude Code still shows the word "routine" in places**

A person looking for cloud scheduled tasks in Claude Code (research preview) may type `/routines` in the CLI and get the same command as `/schedule`, or open the management page and notice that its address is `claude.ai/code/routines`. With a third-party provider, certain Desktop app versions show a sidebar entry labeled **Routines** and a button labeled **New routine**, among other labels. All of these refer to one feature. Scheduled tasks used to be called routines, and these spots were left with the previous name.